A team's Go service might run under a service account key whose scope is the organization, and a developer's local script might use a personal key with the same scope. In both cases, requests made through the Anthropic Go SDK have to state a workspace ID. The place for that ID is a request header named `anthropic-workspace-id`.